**Sending Claude a temperature, or no output at all**

Say a weather tool called by Claude returned "15 degrees". The Claude API needs little to receive it: a `user` message holding one block with a type, the ID of the call, and the string.

```json
{"role": "user", "content": [{"type": "tool_result", "tool_use_id": "toolu_01A09q90qw90lq917835lq9", "content": "15 degrees"}]}
```

For a tool that finishes with nothing to say, the output field can be left off entirely, giving `{"type": "tool_result", "tool_use_id": "toolu_01A09q90qw90lq917835lq9"}`. Both are valid `tool_result` blocks because `content` is not required.